An operations coordinator is sorting out who made each internal page built in Claude. In his export, many rows have no email address, and he cannot tell departed employees' work from automated output.

Two fields in `GET /v1/compliance/apps/code/artifacts` of the Claude Compliance API help him separate the cases. The `user` object, with `id` and `email_address`, is null if an agent session published the Artifact, if the owner's account was deleted, or if the owner is no longer a member of an organization that the API key may read.

The `owner_user_id` field is more durable. It is null for Artifacts published by an agent session. When set, it survives after the owner's account is deleted or the owner leaves every organization under the parent. A row with `owner_user_id` set and a null `user` therefore has a user account as its owner.